Shortly after her home-care agency enabled HIPAA in Claude Enterprise, Beatriz, an Owner of the organization, gets a message from a scheduler. An option he read about in the plugin settings seems to be switched off for everyone, and he wants it on.

He means Skills, which are off by default in organizations that have enabled HIPAA. An Owner can turn them on in Organization settings > Plugins & skills, in the "Policy" tab, so Beatriz has the access to do it.

Before she does, she should know the terms. Skills are available to use in Claude Enterprise, but they are not covered under Anthropic's Business Associate Agreement (BAA). Administrators who enable the feature are responsible for ensuring that their workforce uses it in compliance with applicable legal obligations. If Beatriz switches Skills on, that responsibility is hers, and the scheduler's use of them stays outside the BAA.